**Design note: finance tools behind a single `tool_search` tool**

**Context.** The application gives Claude (`claude-sonnet-5-5`, through the `anthropic` Python client) finance capabilities without loading every definition up front. It follows the Claude Cookbook recipe "Tool search with embeddings", where Claude starts with one meta-tool, `tool_search`, that returns other tools' definitions on request.

**Catalog.** The recipe's finance domain has four tools.

| Tool | Required | Optional |
|---|---|---|
| `get_stock_price` | `ticker` | `include_history` (boolean) |
| `convert_currency` | `amount`, `from_currency`, `to_currency` | none |
| `calculate_compound_interest` | `principal`, `rate`, `years` | `frequency` |
| `get_market_news` | `query` | `limit` |

**Closed value sets.** Where a parameter allows only certain values, its schema lists them in a JSON Schema `enum`, as the compounding `frequency` does:

```python
"frequency": {
    "type": "string",
    "enum": ["daily", "monthly", "quarterly", "annually"],
    "description": "Compounding frequency",
}
```

**Retrieval.** Each tool is stored as an embedding, a vector representing its meaning. When Claude sends a natural-language request, the client embeds it into the tools' vector space, scores it against each tool vector with cosine similarity, and returns the top N tools after sorting by score.

**Embedding model.** SentenceTransformer's all-MiniLM-L6-v2 does the encoding, for three reasons. Its 384 dimensions, against 768+ in larger models, keep it light and quick. It runs on the local machine with no API calls. It is also sufficient for tool search.

**Open option.** A larger embedding model can be tried later if better accuracy is wanted.